A reviewer on an interior-design chat product flags a pull request: the switch over retry outcomes skips one value, the one that seems to cover resuming a half-finished answer when resuming isn't allowed. The author can't reproduce that value in any test.

The value is `continuation_excluded`, a `reason` belonging to fallback credit, the Claude API beta that lets a refused request be retried on another model without paying twice to cache the conversation. The API doesn't return it. A retry that continues the response of a request that can't be continued is rejected with a 400 error, and the redemption mode makes no difference: `strict` and `best_effort` both fail this way. The switch over `usage.fallback_credit` reasons can leave the value out, since there is nothing to handle. The case belongs in the code that catches 400 errors.